An accountant tries to load a file of manually recorded transactions into TRES Finance and gets back an error beginning "Missing required column(s):". He also suspects that a few amounts in the rows are off, and he isn't sure of the steps for uploading. Which of these problems can the TRES Finance plugin's tres-upload-tx-header-validation skill help with?

Only the first one. The skill, part of the TRES Finance plugin for Claude Code, is meant for building, fixing or validating the header row (the first line, which names the columns) of a TRES manual transaction or sub-transaction upload CSV. It is especially intended for the moment after an upload fails with "Missing required column(s): ...". Its scope is the header naming convention alone. Row values and the upload workflow fall outside it, so the suspect amounts and the upload steps are separate questions.